**We've always waited for the session to go idle before running custom tools in Claude Managed Agents. Is that still right when the event has `evaluated_permission`?**

It isn't. When a custom tool use event (`BetaManagedAgentsAgentCustomToolUseEvent`, emitted on the beta session event stream when the agent calls a custom tool) includes `evaluated_permission`, act on it as soon as it arrives:

- On `allow`, run the tool and send `user.custom_tool_result`.
- On `ask`, send `user.tool_confirmation`.
- On `deny`, do not run the tool.

Waiting for `session.status_idle` can stall you, because the session stays `running` while it has other work, and an idle event for this call can come much later or never. The idle check applies only when `evaluated_permission` is absent. The server can also close a call before you answer, for example at an interrupt.